An empty environment variable slips into the container image for a print shop chain's Claude activity report. The job calls `GET /v1/compliance/activities`, receives 404, and the developer spends an hour rechecking the URL for typos.

The URL was fine. The Claude Compliance API answers most unauthenticated requests as though the route were missing: 404 `not_found_error` with the message `Not found`, even on list endpoints. This happens when no key is sent, or when the key is of an unaccepted type, such as a Developer API key (`sk-ant-api03-...`). Accepted keys are a Compliance Access Key (`sk-ant-api01-...`) or a Console Admin API key (`sk-ant-admin01-...`), sent in the `x-api-key` header.

Only two endpoints answer such requests with 401 `authentication_error`: `GET /v1/compliance/organizations/{organization_id}/settings` and `GET /v1/compliance/organizations/{organization_id}/security_posture`.